**`"toolset_name": "computer"` travels in both directions**

`"toolset_name": "computer"` appears on each `tool_use` block that Claude sends from `computer_toolset_20260801`, the computer use toolset, and the application echoes it back. Every `tool_result` that answers a member call, meaning a call to one of the toolset's tools such as `screenshot` or `left_click`, includes the field:

```json
"toolset_name": "computer"
```

Those results are also limited in what they can carry: `text` content and `image` content are the only permitted kinds. Adding the field to results is one of the changes made when upgrading from `computer_20251124` or `computer_20250124`.